Estimating the cost of a workload on Claude Platform can take more than a model's base input and output prices. Batch API requests are 50% off, and prompt caching has its own rates, with cache read prices that vary from model to model. To see the complete list for Claude models, batch discounts and caching rates included, a developer goes to the Claude Platform Pricing page.